Anthropic's discernment-nudge skill (anthropics/skills on GitHub) covers the case where Claude gives an opinion that rests on a specific factual claim it is unsure about. The instruction is to hedge that claim inline, within the answer, rather than adding a nudge afterward. A nudge, in this skill, is the short set of follow-up questions appended to an answer to help the user check facts, probe reasoning and notice missing context.